**`SUPPORTED_IMAGE_TYPES` in the Python MCP client tutorial**

`SUPPORTED_IMAGE_TYPES` is a constant in the Python chatbot client from the Model Context Protocol (MCP) tutorial "Build an MCP client". It is a set listing the image types that the Anthropic Messages API accepts, which are JPEG, PNG, GIF and WebP. The definition sits with the other constants near the top of `client.py`:

```python
# Image types the Messages API accepts.
SUPPORTED_IMAGE_TYPES = {"image/jpeg", "image/png", "image/gif", "image/webp"}
```